While testing a live knowledge base connection, Oskar typed his service key straight into the Python file of his agent's search tool. Now a teammate needs the code, and he wants the key out of it first.

In the Claude Agent SDK workshop project, secrets for real integrations belong in the `.env` file. Oskar adds the new key next to the existing `ANTHROPIC_API_KEY` line:

```
ANTHROPIC_API_KEY=sk-ant-...
KB_API_KEY=your-kb-key
```

His tool code then reads the value with `os.environ["KB_API_KEY"]`, for example when it builds the request header:

```python
headers={"Authorization": f"Bearer {os.environ['KB_API_KEY']}"}
```

He writes no extra loading code. The `load_dotenv()` call in the workshop's `agent_base.py` picks up everything in `.env`, so the new variable is loaded together with the Anthropic key.